How long proposals waited in the review queue, how ready things were at soft freeze (2.5 months before release), whether SDK betas were available, what emergency changes occurred, and how much work managers carried while two cycles overlapped are the subjects of one report. Model Context Protocol (MCP) release managers publish it as a retrospective after the first release made under SEP-3398 (Release Cycle Updates, accepted 2026-10-14). Changing that process substantively requires following the SEP workflow, MCP's proposal process.